You may be asked to confirm program requirements before the terms can be accepted, if you go through the Verification Portal. That route is for when the Programs page of the Claude Console, platform.claude.com/settings/programs, shows no acceptance button on the **Enterprise Frontier Safeguards** card, and you reach it with **Open Verification Portal** on the same page. For this beta feature on Claude Models on Google Cloud (Anthropic managed), the button has the same label on the card and in the portal: **Accept terms**.